**Where a workflow thread's configuration comes from**

In Claude Managed Agents (beta), a dynamic workflow run is work that the session's agent plans as a workflow and spreads over threads. A thread is a context-isolated event stream that runs one agent. The server creates these threads when the workflow needs them, so the client has none to set up.

A thread's agent has one of two origins, and the origin settles what the agent can use.

| | Listed in `workflows.predefined_agents` | Defined by the workflow |
|---|---|---|
| System prompt | Its own | Written by the workflow |
| Model | Its own | The session agent's |
| `tools`, `mcp_servers`, skills | Its own | The session agent's |

A listed agent already exists and behaves as a roster agent does when a coordinator delegates to it. There is one eligibility rule: an agent with `multiagent` set, under either type, cannot be listed or rostered by another agent.

A defined agent differs from the session agent only in its prompt. Its inherited tools keep their permission policies. Today it receives all of the session agent's tools, MCP servers and skills, but the API makes no promise of that, so a design shouldn't treat the full set as guaranteed.

The list can be left out entirely. A research agent with no `workflows.predefined_agents` still runs workflows, and each workflow defines all of the agents it uses.

A client can't study these choices by reading the workflow. The workflow isn't shown to the client, and neither are the calls the agent makes to start and manage runs. The client follows a run through its events, such as `workflow_run.created`, which carries the run's `name`, `description` and `phases`.